**Anthropic's hallucination tests for Claude**

Anthropic regularly tests Claude with thousands of questions specifically designed to trip it up. The questions cover obscure facts, niche topics and cases where the truthful answer is "I don't know." The tests measure things like how often Claude correctly says it is unsure, whether it makes up citations or statistics, and how often it hedges appropriately versus stating something false with confidence. They help Anthropic catch problems and track progress on hallucinations, the errors in which an AI makes something up.